# Questions about the DocumentMCP example server

**What is DocumentMCP?**
It is the sample document management server in Claude Academy's lesson on defining tools with MCP (Model Context Protocol), written in Python with version 1 of the MCP Python SDK.

**Where does it keep documents?**
All of them live in memory, in a simple dictionary named `docs`. Each key is a document ID and each value is that document's content.

**Which tools can Claude call on it?**
There are two. `read_doc_contents` reads a document, and `edit_document` updates one.

**What does Claude get back from a read?**
Given a `doc_id` string that exists in `docs`, the reader executes `return docs[doc_id]`, which hands Claude the whole document as a string. An ID that is absent from the dictionary causes a `ValueError` instead.

**How does an edit work?**
The editor takes `doc_id`, `old_str` and `new_str`, then changes the stored document in place:

```python
docs[doc_id] = docs[doc_id].replace(old_str, new_str)
```

**Can `old_str` be an approximate match?**
No. The call uses Python's built-in string replace method, which needs an exact match, including whitespace.

**Does the example run on version 2 of the SDK?**
Not as written. Its import, `from mcp.server.fastmcp import FastMCP`, fails on version 2 because that release renamed `FastMCP` to `MCPServer`.